**How to handle empty identity fields in Compliance API activities (Python)**

Some fields in the Claude Compliance API activity feed (`GET /v1/compliance/activities`) can be missing, `null` or set. These steps keep a parser from reading too much into an empty value.

1. **Use `.get()` for optional fields.** On an `sso_login_succeeded` activity, which records a successful single sign-on, `mfa_method` may be absent or `null`. When set, it is `"not_used"` or `"unspecified"`. Keep the empty case apart from `"not_used"`.

2. **Test the retention flag for `True`.** On `scim_user_deleted`, `retained_by_another_directory` is `true` when the user's organization memberships all survived the deletion because a different SCIM directory continues to list that user.

3. **Label the empty flag neutrally.** A `null` or absent flag may mean that a membership was removed, that the user had none to remove, or that this was not determined. "Removed" would be wrong for two of those cases.

4. **Read the connection list only after the flag.** `retained_by_idp_connection_ids` holds the identity provider connections, such as "idpc_01Ab...", whose SCIM directories still list the user. Unless the flag is `true`, the array is empty or absent.

```python
def mfa_label(activity):
    value = activity.get("mfa_method")
    return value if value is not None else "no value recorded"

def deletion_label(activity):
    if activity.get("retained_by_another_directory") is True:
        connections = activity.get("retained_by_idp_connection_ids", [])
        return f'{activity["user_id"]} still listed by {connections}'
    return (f'{activity["user_id"]}: membership removed, '
            'none to remove, or not determined')
```

Direct indexing is safe for `user_id`, because that string is required on `scim_user_deleted`.